Letting a user look up earlier Zoom Team Chat messages on a topic takes two of the Zoom plugin's skills working in sequence. The query arrives through zoom-team-chat, the lookup across chat messages is done by zoom-rest-api, and control returns to zoom-team-chat, which shows the matches along with links. This pattern is Example 3, "Search Chat History," among the skill-chaining examples of the plugin's "AI-Powered Team Chat Bot with LLM Integration" use case, kept in the anthropics/knowledge-work-plugins repository on GitHub. The user in that example types `/bot find messages about project alpha`.